**When Claude Desktop loses its connection to an SSH host**

A lost connection does not have to stop work in an SSH remote session, because the Claude Code engine lives on the host and is able to continue without Claude Desktop attached. In Claude Desktop on third-party (3P), which supports these sessions from version 1.40609.0, the time that engines run unconnected can be limited, the user can be alerted, and a long turn can be kept going. These are the options for disconnects and time limits.